**Q: Halfway through a long MCP task my server needs an answer from the client. How does that round trip work with Claude Code?**

Report status `input_required` in your `tasks/get` response and add `inputRequests`, an object that maps a key of your choosing to `{ method, params }`. Claude Code reads it and replies through `tasks/update` with `{ taskId, inputResponses }`. Inside `inputResponses`, the same key maps to that request's result, so you match answers to questions by key.

Two limits shape the design. Claude Code answers each key only once, so a fresh question needs a fresh key. Keys beyond 16 per task are ignored, so plan for no more than 16 questions over a task's life.